Omar, a policy researcher at a city planning office, wrote "I reviewed the output" under a housing brief that he produced with Claude. His director replied with one word: "How?"

The director is asking for the review element of an AI diligence statement, the disclosure that explains what AI did, what the author did, and how the result was verified. This element covers the author's general involvement: how they drove the process, how they gave the AI feedback, and how they supplied the right context. It also describes verification, where specifics matter. Examples include fact-checking claims against primary sources, cross-referencing statistics, or having a colleague review the output.

Omar's new version reads: "I gave Claude our permit data and prior briefs, redirected two drafts, cross-referenced every statistic with the original tables, and asked a colleague to read the final text." He includes only steps that he really took.